# Runbook Review: Four Corrections to an Enterprise Frontier Safeguards Setup Draft

An administrator drafted this runbook after Anthropic approved the company for Enterprise Frontier Safeguards (EFS, in beta) on Claude Platform:

1. Sign in to the Verification Portal and click the setup button.
2. Link every organization, and unlink the extras afterward.
3. Pick a new organization for the research team, then click **Finish without terms**.
4. If an organization isn't offered for linking, skip it.

**Line 1 is too vague.** At portal.anthropic.com, open **Enterprise Frontier Safeguards** under **Programs**, click the setup button shown there, such as **Finish setup**, and follow the prompts. Warn the operator that the prompts ask how each organization is used and whether it processes PHI (protected health information), so those answers should be ready.

**Line 2 assumes an undo that the company doesn't have.** Linking an organization is a choice you can't reverse yourself, and selecting **Customer use** is another. Choose the organizations beforehand.

**Line 3 won't produce the organization.** The portal usually creates a newly picked organization as you accept the terms. **Finish without terms** creates none, and neither does **Cancel**, the button to click when **Finish without terms** is missing. Those buttons suit a company that wants only the data retention exemption, which lets an eligible **Internal use** organization that already has Legacy zero data retention use supported Covered Models (the models that require data retention) under it. Both buttons keep the use you marked, and the terms can still be accepted later.

**Line 4 leaves an organization without EFS.** No organization can use EFS before it's linked to the company in the portal. When the prompts omit a link that you need and give no reason, contact support.